Replacing a user profile is something Claude Platform discourages for end customers served with zero data retention (ZDR): an end customer's profile shouldn't change. Where a company does need a replacement, it shouldn't make one more than once in any 30-day period. Order matters too. The company marks the new user profile as eligible for ZDR first and only then sends the new profile's ID on that customer's requests.